`UnsupportedMCPValueError` is thrown by two of the beta Model Context Protocol (MCP) helpers in the Anthropic TypeScript SDK: `mcpMessages()`, which converts MCP prompt messages, and `mcpResourceToContent()`, which turns an MCP resource into message content. It signals that the Claude API doesn't support a value, such as a resource link or an unsupported MIME type. A third helper, `mcpResourceToFile()`, prepares a resource for file upload and accepts any MIME type.